Beekeepers inspect their hives on a rhythm, so an apiary-management app must capture requests like "every week, six times". Its developer has been storing that phrase as one string and decoding it afterward.

Two related values fit better as a nested object inside the Claude tool's `input_schema`, the JSON Schema that describes the arguments Claude should pass. The `create_calendar_event` tool in the Claude Platform tutorial "Build a tool-using agent" shows the pattern with its `recurrence` field. It has its own `"type": "object"` and `properties`: `frequency` is an `enum` of three allowed values, and `count` is an integer with a minimum of 1.

```python
"recurrence": {
    "type": "object",
    "properties": {
        "frequency": {"enum": ["daily", "weekly", "monthly"]},
        "count": {"type": "integer", "minimum": 1},
    },
},
```

The field is optional because the tool's `required` list names only `title`, `start` and `end`, so a single inspection can omit it.